Only if very few people have the number: that is the condition the Claude Code iMessage plugin's ACCESS.md sets on one of its direct-message policies. The reason is that, under this policy, a pairing code goes out to every contact who texts the Mac. The user then approves a pending code with `/imessage:access pair <code>` or throws it away with `/imessage:access deny <code>`. The policy in question is `pairing`.